**Q: Has anyone doing offensive security said what made the biggest difference for LLM vulnerability hunting?**

One offensive-security team did, in an account included in Anthropic's guide "Using LLMs to secure source code" (May 27, 2026). The team built a harness that gives the agent a test bed and applies a simple verification rule: a finding counts as a true positive only if the agent can build a proof of concept (PoC) and run it on that test bed. After six weeks, the team's assessment was that "the biggest efficacy lever has been giving the model test beds, live systems, and running the PoCs." That judgment is the team's own, as relayed by Anthropic.